Staging and production for a library's book-recommendation chat live in separate Google Cloud projects, both calling Claude Fable 5.1 on Claude Models on Google Cloud (Google managed). Production first called Claude in September 2026, and staging did so the previous spring. An edit to an old turn passes in staging and gets a 400 error in production.

The edit fails the prefix check, which compares the content before each thinking block with what was there originally. For Claude Fable 5.1, Opus 5.5, Sonnet 5.5, and Haiku 5.5, with `prefix_mismatch_behavior` unset, the 400 error applies to Google Cloud projects that first used any Claude model on that platform on or after August 31, 2026. A project that started earlier can get the error or no error.

A clean staging run thus proves little here. The code should be append-only or handle both outcomes.